**How to log what Claude Code reads from the web and from disk**

This Python command hook records `WebFetch`, `WebSearch`, and `Read` calls. Register it for the PreToolUse event with the matcher `WebFetch|WebSearch|Read`. Claude Code passes command hooks their JSON on stdin.

```python
import json, sys

event = json.load(sys.stdin)
name, args = event["tool_name"], event["tool_input"]

if name == "WebFetch":
    line = f"fetch {args['url']} skip_chars={args.get('offset')} prompt={args['prompt']}"
elif name == "WebSearch":
    line = (f"search {args['query']} mode={args.get('mode', 'unset (full search)')} "
            f"allow={args.get('allowed_domains')} block={args.get('blocked_domains')}")
else:
    line = f"read {args['file_path']} start_line={args.get('offset')} lines={args.get('limit')}"

with open("reads.log", "a") as log:
    log.write(line + "\n")
```

1. **Log fetches.** `WebFetch` sends the `url` and a `prompt` that runs on the fetched content. From Claude Code v2.1.290, an optional `offset` can appear as well. It counts characters to skip from the start of the page, and Claude sets it to continue through a long page.
2. **Log searches.** `WebSearch` sends `query`. Its two optional arrays do opposite jobs: `allowed_domains` restricts results to the listed domains, and `blocked_domains` leaves the listed domains out.
3. **Handle a missing `mode`.** On Claude Code v2.1.282 or later, `mode` is `"standard"` for a lighter search or `"extended"` for the full one. Certain sessions omit it, and the call then runs the full search, which is why the script labels the absent case that way.
4. **Keep the two offsets apart.** `Read` sends an absolute `file_path` and has its own optional `offset`, but there it is a starting line number, paired with an optional `limit` on the number of lines. The script labels the `WebFetch` value `skip_chars` and the `Read` value `start_line`.